Pairing a run's start with its end in Claude Managed Agents (beta) needs one shared key and one small container. For dynamic workflows, the container is a set of strings created empty before the session stream is read, so its contents at any moment are the runs still unfinished. The key is `workflow_run_id`, carried by both bounding events. The TypeScript container is `new Set<string>()`, and the Python version looks like this:

```python
open_runs: set[str] = set()
# inside match event.type:
case "workflow_run.created":
    open_runs.add(event.workflow_run_id)
case "workflow_run.status_ended":
    open_runs.discard(event.workflow_run_id)
```